Both `messageBatches.get` and `files.get` authorize metadata and content together on Claude Models on Google Cloud (Anthropic managed). The first covers `GET /v1/messages/batches/{message_batch_id}` and `GET /v1/messages/batches/{message_batch_id}/results`. The second covers `GET /v1/files/{file_id}` and `GET /v1/files/{file_id}/content`. Each of the three predefined IAM roles holds the pair, and that includes the read-only `roles/claude.viewer`.